The social-content-engine skill in Anthropic's Small Business plugin sets a rule for the asset URLs, such as image links, that are attached to staged social posts. Every one must be a permanent export URL. A thumbnail taken from an autofill response is not acceptable, because, as the skill explains, those thumbnails expire in minutes and attach as broken images. Claude is to confirm this before staging anything.